`agent_toolset_20260401`, the built-in toolset of Claude Managed Agents, holds web filters under the names that the Messages API web search and web fetch server tools already use: `allowed_domains` and `blocked_domains`. They are set once on the agent instead of on every request. Each list takes at most 64 entries, `web_fetch` domains cannot include a path, and `max_uses`, `citations` and `cache_control` are not available.

```json
{
  "type": "agent_toolset_20260401",
  "configs": [
    { "type": "web_fetch", "name": "web_fetch", "enabled": true, "allowed_domains": ["arxiv.org"] }
  ]
}
```